A product manager at a consumer chat app is weighing whether to let Claude look things up online. He cares about cost and speed, and he wants to hear from another company that has tried it.

Quora offers one account. Anthropic's May 7, 2025 announcement of web search on the Anthropic API said Quora was bringing web search to its AI platform, Poe. Spencer Chan, Head of Poe Product at Quora, said: "Anthropic's web search tool is a welcome addition to the Poe platform. It is cost effective and delivers search results with impressive speed, which will benefit people who need access to real-time information while using Claude models on Poe."

The cost and speed judgments are Chan's. The launch price was $10 per 1,000 searches plus standard token costs.